**We already have an MCP tunnel in claude.ai from a while back. How do I tell whether it's one of the research preview ones?**

Open the tunnel's page in claude.ai and look for any of three signs. A research preview MCP tunnel shows a **Beta** badge, shows **Beta token**, or has no **Connect tokens** section at all. One of these is enough to identify it.

If your tunnel matches, don't go straight into the standard Claude Enterprise Kubernetes setup. Research preview tunnels have their own procedure, called "Upgrading from research preview", and you should read it first, before you deploy the tunnel stack with Helm, Argo CD, `kubectl apply`, or Kustomize.